Comparing how developers respond to different Claude Code tools calls for figures grouped by tool type. Names such as `write_tool`, `edit_tool`, `notebook_edit_tool` and `multi_edit_tool` serve as the keys for that grouping in the example record from the Claude API's beta Claude Code Usage Report, `GET /v1/organizations/usage_report/claude_code`. The structure is a map rather than an array, so a tool's counts are looked up by its key. The record field that holds this map is `tool_actions`.